Several ways of using Claude Code have no coverage under Anthropic's Business Associate Agreement (BAA) in Claude Enterprise. Work on a phone through the Claude mobile app is one of them. The betas Remote Control, Computer Use, Security and Review are others. Launching a session from the web, from Claude Desktop or with `claude --cloud` makes no difference when the session runs in the cloud, because the BAA excludes all Claude Code cloud sessions.